**I'm writing a parser for the Claude API's Update Workspace response. Are the residency and privacy settings flat strings?**

No, both are nested objects. In the example response from the beta endpoint POST `/v1/organizations/workspaces/{workspace_id}`, `data_residency` holds three members: `allowed_inference_geos`, `default_inference_geo` and `workspace_geo`. The `inference_data_privacy` object also holds three members, `human_review`, `safeguards_storage` and `transcripts_storage`, and each of those is an object with a `type` field. This excerpt shows the two objects:

```json
{
  "data_residency": {
    "allowed_inference_geos": "unrestricted",
    "default_inference_geo": "global",
    "workspace_geo": "us"
  },
  "inference_data_privacy": {
    "human_review": {"type": "disabled"},
    "safeguards_storage": {"type": "internal"},
    "transcripts_storage": {"type": "internal"}
  }
}
```

These are example values, so your Workspace may show different ones. Read the human review setting from `inference_data_privacy.human_review.type`, not from `human_review` directly.